# Code review: gateway settings added to a repository

**The change.** A pull request points Claude Code at the company's LLM gateway (a proxy between Claude Code and the model provider) by adding this to the project's `.claude/settings.json`:

```json
{
  "env": {
    "ANTHROPIC_BASE_URL": "https://llm-gateway.example.com",
    "ANTHROPIC_AUTH_TOKEN": "sk-gateway-key"
  }
}
```

**Blocking: wrong file.** The `env` block is well formed, and a settings file is the right mechanism for keeping gateway values across sessions and applying them to background agents. But `.claude/settings.json` gets committed, so anyone who clones the repository would hold this token. The same block works unchanged in `~/.claude/settings.json` or `.claude/settings.local.json`.

**Suggested fix.** Since only this project needs the gateway, use `.claude/settings.local.json`, whose scope is one project. You will be writing it by hand, so put it in your gitignore before creating it. Claude Code adds the file to your global gitignore only when it saves a setting there itself; a file made by hand or written by Claude needs the manual entry.

**Precedence.** The description says you also export `ANTHROPIC_BASE_URL` in your shell with a different address. When a shell export and a settings-file `env` block set one variable, the settings file wins. Run `/status` to see the base URL and credential source in effect.

**Scope of the claim.** The description says this configures "Claude Code." The CLI reads gateway variables from the shell or a settings file. The other surfaces are the VS Code extension, the desktop app, GitHub Actions, the Agent SDK, and cloud surfaces such as Claude Tag and the web, so state which ones you tested.